Anyone trying to trace why the Claude mobile app treats them as under 18 needs to know where the age on record is kept. It is not something Anthropic can access or change, because the minimum age check relies on what the App Store or Play Store reports. The age information behind that report is managed through the person's Google account or Apple Account.